**Which OAuth standard underlies machine-to-machine MCP access?**

When a background service or long-running worker obtains an access token for a Model Context Protocol (MCP) server using its own credentials instead of delegated user credentials, it relies on the MCP OAuth Client Credentials extension, which is opt-in and whose support varies by client. That extension builds on an existing OAuth 2.0 flow. The flow is the Client Credentials Grant, and its definition is found in section 4.4 of RFC 6749.